**My project already has `@modelcontextprotocol/sdk` in its dependencies. Anthropic's SDK v2 guide for Node MCP servers should apply to it as it stands, shouldn't it?**

No, that package is v1 of the MCP (Model Context Protocol) TypeScript SDK. The mcp-builder skill in Anthropic's anthropics/skills GitHub repository includes a Node/TypeScript guide written for v2, whose package is `@modelcontextprotocol/server`, and the guide describes v2 as the current stable release. For a project that already depends on `@modelcontextprotocol/sdk`, the guide gives two options: follow the skill's v1 guide, or migrate the project to v2 first and then use the v2 guide. The package name is the quick way to tell which version a project is on.